# Worked Example: Caching a Growing Conversation in the Claude API

A chat application resends the full history in `messages` on every Claude API request. Prompt caching can reuse that history, provided a breakpoint (a `cache_control` marker on a content block) tells the API how far the cacheable prefix extends.

The rule for multi-turn conversations is to mark the last content block of the turn that was appended most recently. In pseudocode, for the last user turn:

```
messages[-1].content[-1].cache_control = {"type": "ephemeral"}
```

**Request 1** holds one user turn, and the application marks its final content block.

**Request 2** holds the first user turn, the assistant's reply and a second user turn. The marker goes on the final block of the second user turn. The conversation prefix from request 1 is reused, because earlier breakpoints stay valid as read points.

**Request 3** repeats the pattern with a third user turn and reuses the prior conversation prefix again. Hits build up step by step as the conversation lengthens.

All of this depends on the history staying identical. The cache key comes from the exact bytes of the rendered prompt up to each breakpoint, and one differing byte at position N invalidates every breakpoint at position N or later. Suppose the application rewrote a word in the first user turn before sending request 3. The breakpoints after that word would no longer match. The same loss would follow from serializing a JSON value in the history with its keys reordered, refreshing a timestamp in an early turn, or sending a different tool in the tools list.